**Which search am I using? A guide for Claude Enterprise members under CMEK**

When a Claude Enterprise organization encrypts its data with a customer-managed encryption key (CMEK), each kind of search raises its own consideration. Identify your case below.

**Looking up a project, artifact, or member by name.** These search boxes, whether on the web or in the apps, place your typed terms in the request URL. The terms might therefore end up in logs that your organization's key doesn't cover.

**Typing into the side menu search panel on a phone.** Treat this the same way as the previous case. In the Claude mobile apps, that panel is a name-lookup box, so its terms go in the URL and might be recorded outside the key.

**Searching chats in a mobile app.** The app version decides the outcome. Below 1.260916 on Claude for iOS, or below 1.261123 on Claude for Android, chat search also carries terms in the request URL, with the same logging exposure. Moving to that version or a later one on your platform keeps chat search terms out of the URL.

**Hunting for a Cowork session that ran in the cloud.** The issue here is what can be matched. Such sessions, cloud runs of scheduled tasks among them, have no search index in a CMEK organization. A query finds one only through its title, so recall what the session was called and search for that.